HTTP 400, for example with the text `Invalid workspace ID`, is a response that Claude Desktop on 3P can receive from Claude Models on Google Cloud (Anthropic managed), the Claude API operated by Anthropic and billed through Google Cloud. It calls for reviewing three identifiers. The Claude workspace ID must match the one shown in the Claude Console, where it's listed under **Settings > Workspaces**. The Google Cloud project ID and the model ID, such as `claude-sonnet-5-5`, must also be right.